Per-model instructions in a multi-model Claude API conversation are delivered as a `role: "system"` message appended to the history. The message should say that it replaces the last model's instructions. Anything else that must change mid-conversation is sent the same way. Tool loops are the exception: Claude Sonnet 5.5 can ignore such messages there, so a route that switches inside a tool loop puts every model's instructions in the shared `system` prompt, each labeled.